**Q: `join()` in the Zoom Video SDK throws "Invalid signature". A teammate says the topic I join has to match something inside the JWT. True?**

Your teammate is right. The topic must match the JWT's `tpc` claim, and a mismatch is one of four causes that the partner-built Zoom plugin's web troubleshooting guide (anthropics/knowledge-work-plugins) lists for this error. The other three are an expired JWT, which the `exp` claim reveals, a malformed JWT, and a wrong SDK key or secret.

The guide's fix has four steps:

1. Generate the JWT on the server side.
2. Check its expiration, which is typically 24 hours.
3. Verify that the topic matches the `tpc` value.
4. Verify that the SDK key is correct.